While reviewing a junior colleague's pull request, Daniel notices that the code handling the return from Zoom's sign-in accepts whatever arrives. Nothing checks that the returning request belongs to a sign-in the app actually started.

The zoom-apps-sdk skill in the partner-built Zoom plugin (anthropics/knowledge-work-plugins) addresses this for Zoom Apps, the web apps that run inside the Zoom client. It says to always validate the OAuth `state` parameter in order to prevent CSRF (cross-site request forgery) attacks. The skill gives three steps:

1. Generate a cryptographically random state value.
2. Store it.
3. Verify it on the callback, the request that comes back after authorization.

Daniel asks his colleague to add all three before merging, so that the `state` received on the callback is compared with the stored value.